An `iteration` value of `1` in a Claude Managed Agents outcome does not refer to the first grading pass. The counter is 0-indexed, so `1` means the agent has revised once and the grader (the rubric-based evaluator) is checking again, while the initial pass is `0`. A client sees this number, along with `id`, `outcome_id` and `processed_at`, each time grading of a loop begins, in the beta's `span.outcome_evaluation_start` event:

```json
{ "type": "span.outcome_evaluation_start", "id": "sevt_01def...", "outcome_id": "outc_01a...", "iteration": 1, "processed_at": "2026-03-25T14:01:45Z" }
```